**Adjusting one tool of an MCP server**

To switch an individual Model Context Protocol (MCP) tool on or off, or to give it a permission policy, identify it by the bare name its server reports and set `enabled` or `permission_policy`. Apart from `name`, no other field is accepted for such an entry. In the Claude Managed Agents beta, these per-tool entries form the `configs` array of an `mcp_toolset`, which also supports a `default_config` object for the server's tools. One such entry:

```json
{ "name": "add_issue_comment", "enabled": true }
```